**Self-hosted sandboxes: one unsupported credential type**

Self-hosted sandboxes in Claude Managed Agents (beta) are environments of type `self_hosted`, where your own worker supplies and runs the file and bash tools. They do not support vault credentials of type `environment_variable`. That credential type gives the sandbox an opaque placeholder and substitutes the real secret into outbound requests at egress, and it requires that egress to be Anthropic-managed.